**`CacheControlEphemeralTTLTTL1h`: typo?**

*Spotted this in a teammate's Go pull request for our Claude API client. "TTL" twice looks wrong. Reject?*

Approve it. `anthropic.CacheControlEphemeralTTLTTL1h` is the correct identifier in the Claude Go SDK, doubled "TTL" included. It selects a 1-hour time to live for a prompt cache entry, in place of the default 5 minutes. The value goes in the `TTL` field of an `anthropic.CacheControlEphemeralParam` struct literal, which is assigned to `CacheControl`:

```go
System: []anthropic.TextBlockParam{{
    Text: longSystemPrompt,
    CacheControl: anthropic.CacheControlEphemeralParam{
        TTL: anthropic.CacheControlEphemeralTTLTTL1h,
    },
}},
```

If your teammate had used `anthropic.NewCacheControlEphemeralParam()` there, the entry would have had the 5-minute default.